A company that makes a vulnerability-triage dashboard is choosing which cloud platform will serve its Claude calls. It is approved for Anthropic's Cyber Verification Program, and an architect reasons that any platform will do as long as the team links the cloud account afterward.

That reasoning skips a condition. A linked cloud account is an AWS account, Google Cloud project, or Azure subscription that the organization has proved it administers, and the link lets approved programs apply there. It can't make a program work on a platform that doesn't offer that program. Availability is a separate question to settle before the team commits. The Claude Help Center lists the platforms that offer the Cyber Verification Program, so the architect should check that list, pick a platform on it, and then link the matching account.